**Which command for which job**

Elena leads product for a fitness app and has two chores this week. First she must make sense of a dozen user interviews and a survey. Then she must reorder next quarter's plan. She has added the Product Management plugin in Claude Cowork but isn't sure which skill handles which chore.

The plugin has one for each. `/synthesize-research` synthesizes user research from interviews, surveys and feedback into structured insights, so it suits the interviews and the survey. `/roadmap-update` updates, creates or reprioritizes a product roadmap, so it suits the reordering.

```
/synthesize-research
/roadmap-update
```

Both skills come with the Product Management plugin. Where an admin manages plugins, the plugin may not be available yet. In that case a written prompt can still handle the feedback synthesis.